Imagine discovering, after setup, that your Claude Managed Agents agent needs another OAuth scope on an MCP server or that the server wants an account identifier. With workload authorization grants (a Claude API beta, available by request), the fix is a replacement credential, because the existing values can't be modified. The MCP server's documentation tells you which optional values it expects. This immutability covers `mcp_server_url`, the optional `scope` and the optional `aud_tenant`, the fields you set on a `wag` credential.